**Q: I'm putting together an onboarding reading list about thinking on Claude Platform. How many pages are there, and what does each one answer?**

List these three, since each handles a different question:

- Extended thinking, `https://platform.claude.com/docs/en/build-with-claude/extended-thinking.md`: its parameters, the requirements for `budget_tokens`, and usage examples.
- Adaptive thinking, `https://platform.claude.com/docs/en/build-with-claude/adaptive-thinking.md`: its setup, effort levels, and usage examples for Claude Opus 5.6.
- Thinking, `https://platform.claude.com/docs/en/build-with-claude/thinking.md`: the thinking configuration for each model, and how thinking relates to effort.

Send someone with a `budget_tokens` question to the first, someone who wants Claude Opus 5.6 examples to the second, and someone comparing configurations across models to the third.